An aquarium-care chatbot built on Claude keeps giving vague answers about water chemistry. Its developer wants a helper agent to study last round's conversations and suggest a prompt fix, so they type out an instruction: "read everything in this folder."

That instruction breaks eval hill-climbing, the loop behind `/claude-api hillclimb` in which an analyzer subagent reads transcripts and proposes one change per round. The eval cases are divided into a train split, which the analyzer may read, and a test split, which is scored but never opened. The runner writes a trace for every case it runs, so `traces/` also contains transcripts from outside train. The directory is never passed whole. The developer lists only the trace files whose ids appear in `_state.json.train_ids`, or copies those files to a scratch directory, and tells the analyzer to read nothing else under `traces/`.